**Q: Sessions on our Claude Code self-hosted runner started hanging or switching models. I set `ANTHROPIC_DEFAULT_OPUS_MODEL`. Isn't that enough?**

No. Claude Code 2.1.354 (December 21, 2026) changed the self-hosted runner's default Opus and its default Sonnet. Without access or quota for the new defaults, sessions can fail, hang or switch model, so set both `ANTHROPIC_DEFAULT_OPUS_MODEL` and `ANTHROPIC_DEFAULT_SONNET_MODEL`.

Those two variables don't cover a session that is sent `claude-opus-5-6` (Claude Opus 5.6) by name. If your gateway lacks that model, either add it to the gateway or put a fallback in the runner's settings:

```json
{
  "fallbackModel": ["claude-opus-5-5"]
}
```